The checklist at a ski resort's booking team has one line, "check the vendor signature," and a developer wants to turn it into a real command before installing an MCP tunnel in Claude Enterprise.

Two checks are needed for each of three artifacts, using cosign 3 or later. `cosign verify` covers the signature, and `cosign verify-attestation --type slsaprovenance1` covers the provenance. Run both on the Helm chart and on the two images, with digests from the MCP tunnel releases page rather than the registry.

```bash
(
  set -- \
    --certificate-identity-regexp '^https://github\.com/anthropics/(mcp-gateway|tunnel)/\.github/workflows/publish\.yml@refs/heads/main$' \
    --certificate-oidc-issuer https://token.actions.githubusercontent.com
  for REF in \
    us-docker.pkg.dev/anthropic-public-registry/charts/tunnel@<chart-digest> \
    us-docker.pkg.dev/anthropic-public-registry/images/tunnel-gateway@<gateway-digest> \
    us-docker.pkg.dev/anthropic-public-registry/images/tunnel-client@<client-digest>
  do
    cosign verify "$@" "$REF" > /dev/null &&
      cosign verify-attestation --type slsaprovenance1 "$@" "$REF" > /dev/null &&
      echo "Verified $REF" || exit 1
  done
)
```

Three `Verified` lines mean you can deploy by these digests. With fewer, don't deploy the release.